Amazon Bedrock offers two endpoint types for Claude models, starting with Claude Sonnet 4.5, Claude Haiku 4.5 and Claude Opus 4.5. Global endpoints route requests dynamically for maximum availability. Regional endpoints guarantee that data is routed through specific geographic regions. The choice also affects cost, because a regional endpoint includes a 10 percent premium over a global one.